**Choosing read access, blocked labels and cloud**

Standard read access to Microsoft 365 needs nothing in the **Access** field, while an explicit list of scopes there replaces the default set. Content with certain sensitivity labels is blocked by naming those labels under **Sensitivity labels**, a field that can also stay blank. The values `us-gov-high` and `us-gov-dod` are the alternatives to the default `global` for **Azure cloud**. With the Entra directory's ID in **Tenant ID** and the local-mode app's ID in **Client ID**, these fields configure the local Microsoft 365 connector in Claude Desktop on 3P.